**We're about to add `private_key_jwt` to our auth server metadata. Some customers auto-connect our Claude connector through their own identity provider. Anything that could break?**

Yes, those sign-ins can stop. Under Enterprise Managed Auth (Claude Team and Enterprise plans), an identity assertion is the signed JWT that Claude exchanges for an access token. When the customer's identity provider issues it, that provider sets the `client_id` claim, and the claim has to match the client ID Claude presents to your authorization server. Adding or removing `private_key_jwt` can change the client ID Claude presents, and identity provider-issued sign-ins then fail until administrators update the value on their side. Tell administrators before you make the change, and name the client ID in your setup documentation.